**Preparing for a 1:1 or a feedback conversation with Claude and Cloverleaf**

Getting ready for a one-on-one meeting with a manager, working out how to deliver feedback, and learning how best to collaborate with a named colleague are all questions a user can bring to Claude with the right account connected. The answer is described as specific, behavior-based guidance, produced after Claude finds the colleague in the organization and retrieves insights drawn from that person's assessments. This description comes from the Claude marketplace listing for Cloverleaf, and it applies after the user connects a Cloverleaf account.